For security reasons, approving a pull request is something Claude cannot do when it runs as a GitHub action, and submitting a formal GitHub PR review is also outside its abilities there. Both limits coexist with its capacity to review code and provide feedback. They appear among the stated limitations of Claude Code Action, in the anthropics/claude-code-action repository.